**I changed models in the Desktop app, it hung for a bit, then said it couldn't confirm the model. Which model am I on now?**

You're on the same one as before. The Claude Code message looks like this:

```text
Couldn't confirm model "claude-sonnet-5" with the API, so the model was not changed. Try again, or run /model to see available models.
```

It appears when you switch through the Agent SDK `setModel()` method or an app that runs the Claude Code CLI for you, such as the Desktop app, and the request confirming the model ID with your API endpoint gets no answer within 15 seconds. Make the switch again. If it fails repeatedly, check that Claude Code can reach your API endpoint.